# Design note: holding Claude Code at 200K tokens behind an LLM gateway

**Situation.** A team routes Claude Code through an LLM gateway by setting `ANTHROPIC_BASE_URL`. The gateway rejects any request above 200K tokens.

**What Claude Code assumes.** Behind a gateway or other proxy, each model that Claude Code recognizes gets the context window it has on the Anthropic API. Models that default to 1M tokens, such as Opus 4.7 and later, get 1M without a `[1m]` variant. Opus 4.6 reaches 1M only through `[1m]` and runs at 200K otherwise. A stricter limit enforced by the gateway, or by the server behind it, is invisible to Claude Code.

**Chosen setting.** The auto-compact window is how full the context can get before Claude Code compacts the conversation. Setting it in the environment that starts Claude Code makes sessions on every model compact at the gateway's boundary:

```bash
export CLAUDE_CODE_AUTO_COMPACT_WINDOW=200000
```

**Related setting.** `CLAUDE_CODE_DISABLE_1M_CONTEXT=1`, set in the shell or a settings file, works differently. It drops the `[1m]` variants from the model picker and treats models that default to 1M as 200K models. The behavior at the boundary then depends on auto-compaction. With it on, sessions compact at 200K. With it off, they stop at 200K with the context-limit error. A larger auto-compact window cannot raise that ceiling, because Claude Code caps the window at the model's context window.

**Decision.** The team uses `CLAUDE_CODE_AUTO_COMPACT_WINDOW=200000`, the remedy intended for a gateway that rejects requests above 200K tokens.